Dmitri has been running Claude Desktop SSH sessions on a rented server for weeks. Now he wants to install a plugin directly on that server so that its hooks run. He logs in with a terminal, types `claude`, and the shell can't find the command. This puzzles him, since his sessions clearly run Claude Code on that very server.

Claude Desktop does install Claude Code on the remote machine, but that copy isn't on his `PATH`, so a terminal there may not find `claude`. When that happens, install Claude Code on the remote machine first. With the command available, Dmitri installs the plugin from the plugin marketplace that he used on his computer, starts a new SSH session in Desktop, and confirms that the hook runs.